Before a wind-farm developer commits to a site, someone spends a week reading studies, cross-checking figures, building a cost workbook, and preparing slides. The company's engineer wants an agent to carry the job from first question to final files, and needs a model that will still be around through next summer's 2027 review cycle.

Claude Fable 5.2 (`claude-fable-5-2`) is built for demanding reasoning and long-horizon agentic work, meaning tasks pursued over many steps. Its typical uses match this job: agent sessions lasting hours, multistep deep research, and analysis carried through to a finished document, spreadsheet, or deck.

The dates also fit. Claude Fable 5.2 was released on November 9, 2026, its status is Active (latest), and its retirement is not sooner than November 9, 2027.